**I'm new to evaluating Anthropic's enterprise offerings, so bear with me. My understanding is that under Enterprise Frontier Safeguards, Anthropic keeps the data on its own servers. Have I got that right?**

No, the arrangement is the reverse. Enterprise Frontier Safeguards (EFS) works by storing data in cloud infrastructure that the customer controls, not infrastructure that Anthropic controls. EFS is the Anthropic offering that combines zero data retention (ZDR) with safeguards for detecting misuse, and customer-controlled storage is how Anthropic says it works. If your organization were using EFS, the cloud environment holding that data would be under your control rather than Anthropic's.